**Our admins never wrote any custom text for Inference hooks blocks. Will a denied user be left with no idea what to do next?**

They still get direction. When the AI security server for your Claude Enterprise organization denies a request, the user sees a blocked-by-policy message built from two parts in a fixed order. First comes the reason for that specific request, taken from the `deny_reason` field of your server's verdict. After it comes a standing message that administrators configure, such as who to contact or where to request an exception.

With no standing message configured, a built-in default tells the user to contact the administrators. Writing your own lets you name the actual contact or exception route.